A Claude Cowork user might report "session won't load", "RPC error" or "process already running". These phrases are among the reports that one skill's description lists as cues for using it, and the skill's stated job is fixing the "RPC error: process with name already running" bug. That skill is `fix-stuck-session`, and it comes with the Cowork Session Fixer plugin from the Claude marketplace.